`ToolResultBlockParam`, imported from `anthropic.types` in the Anthropic Python SDK, builds the block that answers a tool call in the Claude Messages API. It goes in a `user` message, and its `tool_use_id` names the `tool_use` block being answered. Filling its `content` with `SearchResultBlockParam` items makes the tool's output citable. Once one item is a search result, all items must be; other block types in the same tool result cause a validation error.

```python
from anthropic.types import SearchResultBlockParam, TextBlockParam, ToolResultBlockParam

tool_reply = {
    "role": "user",
    "content": [
        ToolResultBlockParam(
            type="tool_result",
            tool_use_id="toolu_01A09q90qw90lq917835lq9",
            content=[
                SearchResultBlockParam(
                    type="search_result",
                    source="https://docs.company.com/pricing",
                    title="Pricing Plans",
                    content=[TextBlockParam(type="text", text="The Enterprise plan has custom pricing.")],
                    citations={"enabled": True},
                )
            ],
        )
    ],
}
```